Each morning a marina's harbormaster retypes the tide forecast from a website into a desktop notice-board app. A Python script can hand this to Claude Opus 5.6 on the Claude API with the SDK's browser and computer toolsets (beta). `MyBrowser` and `MyDesktop` are your own driver classes, `backend` and `display` are what they operate, `url_policy` checks `navigate` calls, and `confirm` approves or refuses desktop calls.

```python
with (
    MyBrowser(backend, url_policy=url_policy) as browser,
    MyDesktop(display, confirm=confirm) as desktop,
):
    runner = client.beta.messages.tool_runner(
        model="claude-opus-5-6",
        max_tokens=1024,
        tools=[browser, desktop],
        messages=[{"role": "user", "content": "Copy today's tide forecast into the notice-board app."}],
        stream=True,
        run_tools_eagerly=True,
    )
    for stream in runner:
        print(stream.get_final_message())
```

One `with` statement opens both toolsets. The loop yields a stream per response, and `get_final_message()` returns that response. Setting `run_tools_eagerly=True` allows a call to begin before the response has ended.